**Q: Say my Claude agent has located the config files and fetched a spec, and is about to draft a patch. Under the suggested advisor prompt, is it late?**

It is at the right spot. Anthropic's suggested timing block for the advisor tool (beta), written for coding tasks, tells the executor model to orient first when the task needs it: find files, fetch a source, see what's there. None of that counts as substantive work.

The main call to the higher-intelligence advisor model comes next, before the executor writes, commits to an interpretation, or builds on an assumption. Writing, editing and declaring an answer are what the block classes as substantive, so drafting the patch without consulting first is the point at which the call would be late.